**The tool runner is already under `client.Beta`. Is that enough for `AddTools` and compaction?**

*I assumed everything beta was switched on once I used the beta client in Go.*

Not for these two. In Anthropic's Go SDK, each of these tool runner features needs its own constant listed in `Betas`:

| Feature | Methods | Entry in `Betas` |
|---|---|---|
| Change the tools mid-run | `AddTools(tool)`, `RemoveTools(tool)` | `anthropic.AnthropicBetaInlineTools2026_09_15` |
| Replace the history with a summary | `CompactBeforeNextTurn` | `anthropic.AnthropicBetaCompact2026_09_04` |

The entries are separate, so a runner that both changes its tools and compacts its history lists both constants. The compaction call is written `CompactBeforeNextTurn(anthropic.BetaCompactionConfigUnionParam{})`. The tool runner itself, `BetaToolRunner`, is also in beta.